The Samsara MCP plugin works by giving Claude access to Samsara's tools. As its Claude marketplace listing explains, Claude uses those tools to find the queries available for the user's Samsara account and to run them against the account's live data. Claude also uses them to work through multi-step tasks, and the listing's example of such a task is building a weekly report.